Claude Code v2.1.299 marks a change in how `claude plugin eval` treats a run whose last request the API answered with an HTTP error, such as a rate limit or plan usage limit. Before v2.1.299, that run was graded on what it had produced. From that version on, the run scores 0 with no grader results, and the command exits non-zero. Running `claude --version` shows which version is installed.